**Speaking with Claude in a language other than English**

Speakers of Urdu, Ukrainian, Turkish, Thai, Telugu, Tamil, Tagalog, Swedish, Swahili, Spanish, Slovenian, Slovak, Serbian, Russian, Romanian, Portuguese, Polish, Persian, Norwegian, Marathi, Malay, Macedonian, Latvian, Korean, Kannada, Japanese, Italian, Indonesian, Hungarian, Hindi, Hebrew, Greek, German, French, Finnish, Estonian, Egyptian Arabic, Dutch, Danish, Czech, Croatian, Chinese (Mandarin), Catalan, Cantonese, Bulgarian, Bosnian, Belarusian, Arabic, or Amharic can talk aloud with Claude, with each of these languages in beta. English is supported too and is the one language not in beta. On any plan, across the web, Claude Desktop, and Claude Mobile, these conversations take place in voice mode.